The Branchline plugin, which shows a repository's Git history live beside the chat in Claude, has a "What's included" list on its Claude marketplace page. That list contains a single entry, the file `register.tsx`, which is labeled as a Hook. No other component appears in Branchline's list of included items.